# A tour of the parts that live in your own code on Claude Platform

Some Claude Platform features leave execution to the developer, and the Anthropic SDKs supply building blocks for several of them.

The baseline case is the custom tool. You describe it with three things: a name, a description and an input schema. Claude can then ask for a call, but the running is done by your code, which sends the result back. A tool named for looking up a library book does nothing until your program performs the lookup.

Screen-based work needs an environment from you as well. The browser use tool lets Claude navigate, read and interact with webpages in your own browser environment. The computer use tool covers a whole desktop through screenshots, mouse and keyboard. For both, the Python and TypeScript SDKs provide toolset classes that connect the tool to a browser or desktop that you supply.

Running your own Model Context Protocol (MCP) client creates a translation job, since MCP types and Claude API types differ. Client-side MCP helpers in the SDKs convert between the two. They fit cases such as local servers, MCP prompts and MCP resources.

Refusal handling can also live in the application. Client-side fallback is an SDK middleware that retries a refused request on whichever fallback models you list.

| Building block | What you provide |
| :--- | :--- |
| Custom tool | Definition and execution |
| Browser or computer use toolset (Python, TypeScript) | The browser or desktop |
| Client-side MCP helpers | The MCP client |
| Client-side fallback | The list of fallback models |